**Where Claude Code and its installer fetch releases**

Until April 20, 2026, Claude Code and its installer used a `claude-code-releases` URL hosted on `storage.googleapis.com`. Version 2.1.116 moved both to a different host on that date. Anyone checking which address an installation contacts should expect, for that version's behavior, the host `downloads.claude.ai` and this full URL:

```
https://downloads.claude.ai/claude-code-releases
```